In the cold-start-interview skill of Anthropic's ip-legal plugin (claude-for-legal repository), the practice mix, meaning the IP areas the user said they work in, prunes Parts 1 to 3 of the interview. Part 1, practice-area mix, is pre-filled with those picks, and the volume follow-up is asked only for them. Part 2, jurisdiction footprint, asks only subquestions for areas the user practices: no marks question for a patent-only practice and no patents question for a trademark-only one. Part 3, practice documents, requests only relevant documents, so a patent-and-OSS (open source) practice is not asked for brand guidelines.